Priya has just joined a logistics company, where a teammate set up an AI agent on Amazon Bedrock months ago. She has the agent's ID in a chat message and has been piecing together its setup from old screenshots. She wants to see what is actually stored.

The Get Agent (Amazon Bedrock) endpoint, part of the Claude API beta, fits this need because it retrieves a single Managed Agents agent on Amazon Bedrock. The request uses the GET method and places the agent's ID at the end of the path:

```
GET /anthropic/v1/agents/{agent_id}
```

Priya replaces `{agent_id}` with the ID that she was given. The path begins with `/anthropic/v1/`, and each call returns one agent as a `BetaManagedAgentsBedrockAgent` object. The example response includes the agent's name, model, system prompt, tools and version.